**`cost.total_cost_usd` and `cost.total_duration_ms` in the Claude Code status line**

`cost.total_cost_usd` and `cost.total_duration_ms` are two fields in the JSON session data that Claude Code sends on stdin to a status line script. The status line is a customizable bar at the bottom of Claude Code that displays whatever that script prints. The first field gives the session's estimated cost, and the second gives its elapsed time. A script that reads both can keep spending and duration visible while you work. In Bash, `jq` extracts them:

```bash
input=$(cat)
COST=$(echo "$input" | jq -r '.cost.total_cost_usd // 0')
DURATION_MS=$(echo "$input" | jq -r '.cost.total_duration_ms // 0')
```